A market research pipeline runs long jobs and continues them using resumption tokens. The engineer configured this tool entry, yet logs for one turn show more than ten pages retrieved:

```json
{"type": "web_fetch_20250910", "name": "web_fetch", "max_uses": 10}
```

This is expected with Resumable Messages, which are in beta on Claude Platform. Ordinarily, the `max_uses` parameter of the web fetch tool limits fetches across a single turn. Once a turn is resumed with a resumption token, the limit applies to each request separately and no longer to the whole turn. The total for that turn can therefore go above `max_uses`.

For the pipeline, the value 10 should be read as a per-request cap whenever resumption tokens are in play. Estimates of total fetches need to account for how many times the job resumes the turn.